Before launch, the founder of a language-tutoring app builds a cost model for an agent that prepares lesson plans in long working sessions. Her sheet has one column, for tokens, and she has not yet chosen between buying from Anthropic and going through AWS.

Claude Managed Agents fits this kind of session-based work, and its bill has two parts, so the sheet needs a second column. Tokens are charged at the chosen model's rates. Session runtime is charged at $0.08 USD per session-hour, and it accrues only while the session's status is `running`.

Her hosting choice matters too. On Amazon Bedrock, AWS bills Claude Managed Agents usage, and the Managed Agents rates on Anthropic's pricing page don't apply. If she picks Bedrock, she should not copy those rates into her forecast.